**Q: Done with the Chat SDK × Claude Managed Agents demo. How do I clean up?**

Archive the agent and the environment that `npm run setup` created. The quickstart in anthropics/claude-quickstarts gives this command, which reads both IDs from `.env`:

```bash
node --env-file-if-exists=.env --input-type=module -e 'const client = new (await import("@anthropic-ai/sdk")).default();
await client.beta.agents.archive(process.env.CLAUDE_AGENT_ID);
await client.beta.environments.archive(process.env.CLAUDE_ENVIRONMENT_ID);'
```

Two warnings apply before you run it. Archiving is permanent, so do it only when you are really finished with the demo. Archiving the agent also hides its sessions from the sidebar, so your past conversations will no longer be listed in the chat page.